The product owner of an account opening form is about to let support staff watch customers fill it in, and she asks what the staff should be able to see. The Zoom plugin's Form Completion Assistant use case covers this in its "Privacy First" best practice for co-browsing, in which an agent views the customer's form through the Zoom Cobrowse SDK. Masking hides a field's value from the agent.

The practice has three rules. Mask fields by default and unmask only if absolutely necessary. Show clear indicators when fields are masked. Get consent before starting the session.

The use case's recommended full masking pattern selects the hidden fields by CSS selector:

```javascript
const settings = {
  piiMask: {
    maskType: "custom_input",
    maskCssSelectors: ".pii-mask, .sensitive, [data-private]"
  }
};
```

As an indicator, its sample loan form prints "This field is hidden from support agents" after each masked input.